Working out the last possible filing date is a calculation, and Westlaw Deep Research does not cover calculations. Outcome predictions are excluded in the same way. For both, the guidance states only that the request is out of scope of Westlaw Deep Research and recommends no other product to use. That treatment is written into the CoCounsel Legal plugin's `cocounsel-legal:deep-research` skill in the anthropics/claude-for-legal repository.